At a pet-sitting marketplace, the developer's habit with a troubled agent session is to wait and poll, hoping the leftover work winds down by itself. The wait isn't needed, because there is a direct way to end that work.

With async tools in Claude Managed Agents (beta, header `managed-agents-2026-04-01`), a session can hold open scripts, and interrupting the agent ends them. Two situations call for it:

- A `session.error` event has arrived and the status is still `running`. That is expected while scripts are open, since many errors stop the agent and leave them open.
- A `model_request_failed_error` event arrived because the Messages API refuses async tools for the thread's model or for your organization. Interrupt first, and then create a new session without async tools or, if the model is the cause, with a supported model.